On a recipe-scaling app, the Claude Haiku 4.5 coding agent sometimes asks for a plan before opening any file and sometimes only after finishing its edits. Neither moment is right.

The agent uses the advisor tool (beta, tool type `advisor_20260301`), in which an executor model consults a stronger advisor model. Anthropic's Haiku coding system prompt block puts the call between two kinds of activity. Orientation, meaning finding files, fetching a source, or seeing what's there, comes first. Substantive work, meaning writing, editing, or declaring an answer, comes after the consult.

The block also sets frequency. On tasks longer than a few steps, it asks for at least one call before committing to an approach and one before declaring done. On short reactive tasks, where tool output just read dictates the next action, there is no need to keep calling. Use this block for predominantly coding workloads, since it costs accuracy on retrieval.